Between jobs, an electrician on a Max plan hears from a coworker that Claude can put something custom on a phone's main screen. He opens the Claude app on his Android phone and is unsure where to begin.

The Claude changelog entry of December 14, 2026, gives two steps for creating a Home Screen widget, the small panel that sits among a phone's app icons. First, he updates the Claude mobile app. Second, he opens a chat and asks Claude to make a widget for his Home Screen, so the request is an ordinary chat message. The feature is in beta for Pro, Max, and Ultra plans, and on Android it needs version 12 or later, which he should check on his phone. On iPhone and iPad, the same two steps apply on iOS 26.4 and later.